A financial journalist on deadline plans to ask her AI assistant about many companies in quick succession, then add context on national economies. She worries about hitting a cap on requests halfway through. That cap is called a rate limit, and Finance Toolkit, a plugin in the Claude marketplace, plans for it. The plugin uses a Financial Modeling Prep API key for 30+ years of financial data, and its listing says that a rate limit fallback to Yahoo Finance is built in. For the economic background in her story, the data comes by a different route: the listing states that macro databases from OECD and GMDB are accessed independently. She can therefore expect Yahoo Finance as the fallback, and OECD and GMDB as the macro databases.